**Q: Can a Linux bot in a Zoom Video SDK session message just one person? I believe the chat API supports private messages as well as messages to the whole session.**

It does. Chat goes through `IZoomVideoSDKChatHelper`, the chat helper that `getChatHelper()` returns from the SDK object. The Zoom plugin's Video SDK Linux guide shows two calls on it. `sendChatToAll(...)` takes the text and sends it to everyone in the session, while `sendChatToUser(user, ...)` takes a participant first and then the text, and sends that participant a private message.

```cpp
IZoomVideoSDKChatHelper* chat = video_sdk_obj->getChatHelper();
chat->sendChatToAll("Hello!");
chat->sendChatToUser(user, "Private message");
```